Advisor tool requests get special treatment from Claude's token counting endpoint, `messages/count_tokens`. Every other server tool, including web search, web fetch, code execution and tool search, causes an `invalid_request_error`, while the advisor tool is accepted alongside client tools. Its count has a limited scope, though: for a request with the advisor tool, the returned number covers the executor's first sampling call and no more than that.